**Writing a Claude Code permission rule for a folder with parentheses in its name**

A directory called `Finance (2024)` can go into a Claude Code permission rule without escape characters. You type the path as it is, which gives `Edit(./Finance (2024)/**)`, and Claude Code accepts it as valid. This works because parentheses within the content part of a `Tool(content)` rule are treated as literal text. The text of the "Malformed Tool(content) rule" message says the same thing: "parentheses inside the content are literal".